A consultant who sells her firm's analytics services has ten minutes before a call. She wants an opener that is more specific than asking how the quarter is going.

The last two steps of the contact-research skill in the Common Room plugin address this. Claude first pulls a short snapshot of the contact's company: open opportunities, expansion or churn signals, whether other contacts there are active, and how this person's engagement compares to theirs. It then picks the 2–3 strongest conversation hooks. A hook can be a recent activity of the contact's own, a visited page that signals evaluation, a job change or company news, the persona from Spark (Common Room's research on the contact), or a role in an active deal. These steps are skipped for people found only in Prospector, which has no activity, scores or Spark.